While reviewing an older invoice-extraction service, Fatima finds that its size check before each request sends the response schema in a top-level field called `output_format`. She wants to know whether that code will keep working.

On the Claude API's beta token counting endpoint, `POST /v1/messages/count_tokens`, the `output_format` body parameter is deprecated and will be removed in a future release. It holds a schema that specifies Claude's output format, and `output_config.format` replaces it. The fix is to move the schema into the `format` field of `output_config`, which has a `type` of `"json_schema"` and a `schema` holding the JSON schema:

```json
{
  "output_config": {
    "format": {
      "type": "json_schema",
      "schema": {
        "type": "object",
        "properties": { "invoice_total": { "type": "string" } }
      }
    }
  }
}
```

Fatima deletes the `output_format` key from the request body and sends this object in its place.